**How to bring a proposal to the MCP Core Primitives Working Group**

The Core Primitives Working Group (WG) of the Model Context Protocol (MCP) works on tool results. These steps show where to take a proposal and who decides on it.

1. **Find the group.** Its Discord channel is `#core-primitives-wg`. Proposals are developed in the GitHub repository `modelcontextprotocol/core-primitives-wg`.

2. **Attend a Working Session.** The group meets weekly for 60 minutes of technical discussion and proposal review. Meetings appear on the community calendar at https://meet.modelcontextprotocol.io/tag/core-primitives-wg.

3. **Identify the relevant lead.** There are two. Kurtis Van Gent of Google (GitHub @kurtisvg) champions the tool result shape work item. David Soria Parra of Anthropic (GitHub @dsp-ant) champions tool result stability.

4. **Expect the leads to set the order of work.** WG Leads decide on their own about meeting logistics, scheduling and proposal prioritization. They also triage and close in-scope SEPs (specification proposals) autonomously, and that decision comes with a documented rationale.

5. **Build consensus on the design.** Technical design within the group's scope is settled by WG consensus, which is a different authority from the leads acting alone.

6. **Plan for approval beyond the group if the specification changes.** An additive spec change needs WG consensus and then Core Maintainer approval. A breaking or fundamental spec change needs both of those plus wider review. If the proposal would enlarge the group's scope, Core Maintainer approval is required for that expansion.

Membership follows a separate path from proposals: a new WG Member is approved through WG Member sponsors.